The tunnel's page is where an Owner finds, by name, the tokens of a removed Claude Enterprise MCP tunnel install and revokes them. Ask for two kinds: the install's own connect token and any setup token that it got. A connect token shared with another install is handled differently. Keep it for now, and after the last removal step, replace the connect token on that other install.